On Monday, Bashir added an entry to the list of permissions that his Claude apps gateway requests from the identity provider (IdP). By afternoon, developers who were already signed in had refreshes failing with `invalid_scope` at `token_endpoint`.

His `gateway.yaml` has `oidc.scope_on_refresh: true`, an option for Claude Code v2.1.260 or later on the gateway server that resends the sign-in scope list on each token refresh. An IdP that granted fewer scopes than requested can reject such a refresh, and existing sessions are affected too when entries are added to `scopes` while the option is on. The remedy is to unset `scope_on_refresh`.

Teams that keep it on have a second thing to check. If sign-in or policy matching depends on groups and the refresh-time id_token omits them, they also set `userinfo_fallback: true` so the gateway fills groups from the userinfo endpoint.